**I run IT for a law firm, and my understanding is that Claude's legal tooling comes with SSO, SCIM and audit logs. Is that right?**

Yes, according to Anthropic. Its guide "Claude for the legal industry" says that all of the Claude ecosystem for legal runs on the enterprise controls that regulated organizations require. The guide's list includes SSO, SCIM, audit logs, custom data retention, and ISO/IEC 42001:2023 certification. "All of it" refers to the full set of components the guide names: connectors, plugins, partner MCP apps, and pre-built agent roles for in-house, law firm, and compliance work. The guide introduces the five controls with the word "including," so it presents them as examples from the enterprise controls.